`binary` and its unsigned counterpart `ubinary`, when passed as `output_dtype` to a Voyage AI model that supports them, return a list whose length is 1/8 of the embedding's actual dimension. Every dimension is quantized to a single bit, and eight such bits share one 8-bit integer. A 512-dimensional embedding thus arrives as 64 integers, and a 1024-dimensional embedding arrives as 128.